**The coordinate frame of Claude's points and boxes**

The coordinate frame for locations Claude returns is the resized image, meaning the upload after Claude fits it to the model's native resolution. Values are pixels counted from `(0, 0)` in the top-left corner, with x rising to the right and y rising downward. They match the developer's original file directly when Claude had nothing to resize, either because the file already fit or because it was resized in advance to the size Claude processes. Otherwise the application has to rescale them.